A second-year engineering student is filling in his career action plan and keeps leaving the conversation with Claude to check small facts in another tab. He wants a few details about a robotics company he is targeting, recent industry events in automation, and a program where he could build CAD skills.

All three are lookups that suit Web Search in the Claude app, the feature that lets Claude search the web for current information. In career planning it fits quick, specific questions such as details on target companies, recent industry events, or potential skill-building programs. He checks that Web Search is enabled and asks in the same chat: "Which recent industry events in automation should I know about?" If he has the new Claude experience, he will find no web search toggle, because Claude searches the web when it helps. Deeper analysis belongs to a different feature, Research.